A first-semester clinic student has just received the write-up of his client interview and asks where he should save it and whether it counts as finished work.

The top of the document answers both questions. Intake summaries produced by the `/legal-clinic:client-intake` skill in Anthropic's claude-for-legal legal-clinic plugin are labeled "[AI-ASSISTED DRAFT — requires student analysis and attorney review]", so it is a draft.

Below the label is a privilege and confidentiality notice. It says the summary is derived from client communications that may be privileged, confidential, or both, and that it inherits their privilege status. Distributing it beyond the privilege circle, including outside the clinic, can waive privilege. The notice gives three instructions: keep the summary in the clinic's privileged file store, mark it appropriately, and make distribution decisions with the supervisor. He saves it there and asks his supervisor before sending it anywhere.